An offer to write a summary and pass the job on can arrive unprompted from Claude Fable 5 in a very long session, as can a suggestion to begin a new session or a cutback in its own work. These cases are rare. To find the likely cause, check what the harness (the code running the agent) puts in front of the model: most often it is a remaining-token countdown. The guidance is to avoid surfacing explicit context-budget counts where possible.